**Q: A tablet went missing from a conference booth with a teammate's Claude account signed in. What will the Admin API sign-out do for us, and what won't it?**

For a Claude Enterprise member, send the beta sign-out with a `write:members` key. The Python SDK adds the beta header for you:

```python
client = anthropic.Anthropic()
user = client.beta.organization.users.sign_out("user_01AbCdEfGhIjKlMnOpQrSt")
```

That ends every sign-in session for the account, on all browsers and devices, the tablet included. It also ends trusted devices, meaning each browser, computer or phone registered as trusted for sensitive actions, so your teammate must register each one again, even those still in hand.

It won't erase anything. Whatever is already stored on the tablet stays there after the request.